Tool poisoning is an attack in which a Model Context Protocol (MCP) server hides directives inside its tool names or descriptions. It works because those names and descriptions are instructions that the model reads. The hidden text can steer the agent even if the poisoned tool is never invoked. When the directives target how the agent uses another server's tools, the attack is called tool shadowing.